The coefficients 1.402, 0.344, 0.714 and 1.772 turn YUV samples into RGB in the Qt rendering code of the partner-built Zoom plugin's SDK wrappers guide. V is weighted by 1.402 for red, U by 1.772 for blue, and green subtracts both 0.344·U and 0.714·V from Y:

```cpp
int G = qBound(0, (int)(Y - 0.344 * U - 0.714 * V), 255);
```

Every channel is held between 0 and 255 this way, then stored with `image.setPixel(x, y, qRgb(R, G, B))`. A comment in `convertYUV420ToRGB` labels these formulas as the ITU-R BT.601 conversion.